The owner of a publishing house's Claude Enterprise account has a key ready in Azure Key Vault and clicks **Add**. The dialog sits for several seconds, and he wonders whether it has stalled and whether last year's data will be covered.

On Claude Enterprise, a customer-managed encryption key (CMEK) is added in claude.ai, under **Encryption keys** on the Data and privacy page of **Organization settings** (https://claude.ai/admin-settings/data-privacy-controls). This takes an Owner or Primary Owner.

The check after **Add** can take up to 30 seconds, so a short wait is normal. **Encryption key configured.** signals success, and he clicks **Done**. **The encryption key couldn't be added.** signals failure, in which case he finds the cause and retries.

As for coverage, the key protects data written from that point on. He should also tell users which features changed, since adding the key affects everyone in the organization.